**Q: Adding `mcp_servers` to our Messages API calls. The org is on EFS ZDR, so that traffic is still zero retention, right?**

It isn't. The MCP connector is rated "No" for zero data retention, and its data is retained according to standard policy.

The same rule covers Legacy ZDR (legacy zero data retention) and EFS ZDR (Enterprise Frontier Safeguards, in beta). When you use a Claude API feature rated "No", the data it handles falls outside your arrangement and follows that feature's own documented retention policy. Don't expect the API to block the call either. Both points apply unless the eligibility table's Details column says otherwise. Batch processing has such a note: under EFS ZDR, the Batch API refuses new batches for some organizations.